`matters/_log.yaml`, the one-row-per-matter ledger of the `litigation-legal` plugin in anthropics/claude-for-legal, is written by three commands:

```
/matter-intake
/matter-update
/matter-close
```

Editing the file directly is also allowed, with one condition: the change should be reflected in the affected matter's `history.md`, the append-only event log kept in that matter's folder.